**A colleague told me to "check the Inspector" on a Managed Agents session. What is that, and how do I open it?**

The Inspector is a side panel in the Console's session viewer for Claude Managed Agents. You reach the viewer through the Console sidebar under **Managed Agents**, then **Sessions**, and it is limited to Developers and Admins. Press the `d` key to toggle the panel.

Five tabs make up the Inspector:

- **Session**: details, metadata and cost against the budget
- **Events**: the raw events
- **Tools**: statistics for every configured tool
- **Resources**: mounted files, repos, memory stores, output files and skills
- **Threads**: per-thread status, context size and cost